A morning-announcement script for a school, written in Ruby, must print only Claude's readable sentences, even though answering involves a forecast lookup and an attendance total in between.

The beta tool runner in the Claude Ruby SDK handles those in-between calls: it runs each requested tool and sends the result back to Claude. It is created with `client.beta.messages.tool_runner`, and `tools` takes instances of `Anthropic::BaseTool` subclasses, made with `.new`. The model here is `claude-opus-5-6`.

```ruby
runner = client.beta.messages.tool_runner(
  model: Anthropic::Model::CLAUDE_OPUS_5_6,
  max_tokens: 1024,
  tools: [GetWeather.new, CalculateSum.new],
  messages: [
    {role: "user", content: "What's the weather like in Paris? Also, what's 15 + 27?"}
  ]
)

runner.each_message do |message|
  message.content.each do |block|
    puts block.text if block.is_a?(Anthropic::Beta::BetaTextBlock)
  end
end
```

`each_message` yields the messages from Claude, and the `is_a?(Anthropic::Beta::BetaTextBlock)` check limits the output to text blocks.